Saying "Got it, I've saved your business profile!" with no preview leaves an owner unaware of what was written and unable to fix an answer that was misheard. A save of that kind is described as intrusive. Displaying the draft first doubles as a check on Claude's understanding and frequently draws out a fix the owner would otherwise not have mentioned. For these reasons, smb-onboard, the onboarding skill in Anthropic's Small Business plugin, instructs Claude to hold the write until the owner has seen and approved the profile.